`search_result_index` identifies which `search_result` block (a piece of your content sent for Claude to cite) a `search_result_location` citation refers to in the Claude Messages API. To resolve it, walk through the request's messages from first to last and number each `search_result` block as you meet it, starting at 0. Blocks in user messages and blocks nested in a `tool_result` share the same sequence, and the count does not restart with a new message. The block whose number equals the citation's index is the one that was cited.